Asked on a vendor questionnaire whether a comic-translation service uses the Anthropic managed or Google managed Claude offering, its developer checks the code. The servers run on Google Cloud, but every Claude request goes to `api.anthropic.com` with an API key.

The correct answer is neither. Code that calls `api.anthropic.com` with an API key uses neither Claude Models on Google Cloud (Anthropic managed) nor Claude Models on Google Cloud (Google managed). Those offerings have their own hosts, `claude.googleapis.com` and Agent Platform hosts such as `aiplatform.googleapis.com`, and both use Google Cloud credentials.

If the team wants Claude charges on its Google Cloud bill, it can move these calls from its existing Anthropic organization to Claude Models on Google Cloud (Anthropic managed). Anthropic operates the Claude API in that offering, and the request format is the same as the Claude API's.